**An answer ended mid-sentence late in a very long Claude conversation, though the request went through fine. How do I detect this, and see it coming?**

Check the response's `stop_reason`. A value of `model_context_window_exceeded` means generation ran into the context window limit and stopped there. The Claude API accepts a request even when the input plus `max_tokens` is larger than the window, so acceptance doesn't guarantee room for the full output.

Thinking contributes to the squeeze: the current request's thinking uses the window, and so do kept blocks from earlier requests. To see it coming, use token counting, which measures a conversation before you send it.